# Code review: SSH settings for Claude Desktop on 3P

A colleague submitted these managed configuration values, written as JSON, to give Code users in Claude Desktop on 3P (third-party) a shared build host. Users' `~/.ssh/config` defines the alias `build` with `HostName build01.corp.example.com`, reached through the jump host `jump.example.net`.

```json
{
  "sshHostAllowlist": ["build"],
  "sshConfigs": [
    { "name": "Build host", "sshHost": "build", "startDirectory": "src" }
  ]
}
```

**The allowlist names an alias.** `sshHostAllowlist` (string array, since 1.40609.0) turns on SSH sessions for the hosts it lists. It needs the `HostName` value, and jump hosts belong in it too. An entry is a hostname or a wildcard, `*.corp.example.com` also matches `corp.example.com`, and `*` allows any host. Deleting the key is no fix: unset, SSH is off unless the device's Claude Code managed settings list hosts. `sshConfigs` connections are all checked against this list.

**`id` is missing.** Each entry requires `id`, `name` and `sshHost`. The `id` is unique in the list, and a user's entry with the same ID in Claude Code's user settings replaces this one. The alias is valid in `sshHost`, as are host and user@host.

**`startDirectory` is malformed.** It begins with `/` or `~/`. The other optional attributes are `sshPort` (1 to 65535) and `sshIdentityFile`, a private key path on the user's device.

```json
{
  "sshHostAllowlist": ["build01.corp.example.com", "jump.example.net"],
  "sshConfigs": [
    { "id": "build", "name": "Build host", "sshHost": "build", "startDirectory": "~/src" }
  ]
}
```

**Before merging.** `sshConfigs` (since 2.42304.0) shows the entry to everyone in Code's environment menu, where it is selectable but not editable or removable; users may add their own. The app may forward the session's inference credential to the host (no AWS sign-in or Google credentials file), and `otlpEndpoint` adds your collector endpoint and headers. Removing a host later ends its sessions and terminals within minutes.